Incognito chats in Claude are temporary conversations. Claude doesn't save them to the user's chat history, and it doesn't save them to Claude's memory either. Temporary does not mean that the conversation is discarded at once, however. An incognito chat is still retained for 30 days by default. Where an organization has a custom data retention setting, which is available for Enterprise plans, the chat can be retained longer in accordance with that setting.